"Where in the AWS quota tools do I see our Claude limits?" asks a cloud engineer whose company is adding automatic photo-caption writing to a stock image library. The company signed up for Claude Platform on AWS this week, and he plans to push the whole back catalog through at once.

AWS quota systems are the wrong place to look. Anthropic operates Claude Platform on AWS and manages its rate limits directly. He can view them on the **Rate limits** page of the Claude Console. As a new organization, his company begins on the Start usage tier.

His plan to jump from no traffic to a full catalog run meets a second constraint. Claude Platform on AWS is subject to ramp limits, which cap how quickly an organization's token usage on a model can grow. The rollout needs to account for both the tier's rate limits and that cap on growth.